`BetaManagedAgentsUserMessageEventParams.Content` holds the body of a user message sent to a Claude Managed Agents session with the Anthropic Go SDK (beta). It is a slice of `BetaManagedAgentsUserMessageEventParamsContentUnion`, not a plain string. For text, the element's `OfText` field takes a pointer to `anthropic.BetaManagedAgentsTextBlockParam`, whose `Text` field contains the words.

```go
msg := &anthropic.BetaManagedAgentsUserMessageEventParams{
    Content: []anthropic.BetaManagedAgentsUserMessageEventParamsContentUnion{{
        OfText: &anthropic.BetaManagedAgentsTextBlockParam{
            Text: "Summarize the repo README",
        },
    }},
}
```